**Q: Getting `CONNECT tunnel failed, response 403` whenever Claude Code runs a download in the sandbox. Is the remote server rejecting me?**

With Bash sandboxing on, treat this as a blocked host first. The sandbox limits which hosts (websites or servers) Claude's shell commands can reach, and both `CONNECT tunnel failed, response 403` and `Connection blocked by network allowlist` have the same fix:

1. Add the host to the `sandbox.network.allowedDomains` list.
2. If the request keeps failing, ask Claude why the sandbox network proxy refused the host.

The proxy can give a specific reason, such as `host is on the deny list` or `only managed settings can add it`, and each reason has its own fix. If your organization requires Bash sandboxing, save the change in `~/.claude/settings.json`.